While connecting a hotel-booking chatbot on Azure App Service to Claude, a developer typed the Microsoft login address into the Claude Console from memory. It looks about right, yet the token exchange is refused with `Authentication failed`.

In Workload Identity Federation with Microsoft Entra ID, the federation issuer is the Anthropic record for the tenant that signs the workload's tokens. Its `issuer_url` has to match the token's `iss` claim exactly, so a nearly correct address fails. He should decode the Entra token and compare the two strings. A v2.0 token carries this issuer:

```
https://login.microsoftonline.com/<TENANT_ID>/v2.0
```

The decoded `ver` claim tells him which token version he has, `1.0` or `2.0`. The URL above applies to v2.0 tokens. In the **Connect workload** wizard, the **Token issuer** selector defaults to v1, so v2.0 tokens call for choosing **v2.0 (login.microsoftonline.com)**.